Moving an existing Zoom app onto fine-grained OAuth scopes means clicking Migrate twice, first on the Scope page's Development tab and last on the Production tab. The developer starts by going to Manage, selecting the app and editing it. Between the two clicks, they review the granular scopes that were assigned automatically, remove any that are unnecessary, mark some as optional, and test. The Zoom plugin's zoom-oauth skill (anthropics/knowledge-work-plugins) lists this procedure as migrating classic to granular scopes.